**How do I tell an oversized file from full storage?**

*I'm writing error handling for our Claude Files API uploader. I assumed both size problems come back as 413. Is that correct?*

No, the two limits use different status codes. A single file over 500 MB returns a 413 (file too large). An organization that has reached its 1 TB storage limit gets a 400 (storage limit exceeded).

The first cap applies to each file, while the second counts total storage for the whole organization. A 413 therefore points at the file you are sending. A 400 needs a closer look, because the Files API also uses it for other problems, such as an invalid file name or an attempt to download a file you uploaded. Don't treat every 400 as full storage.